A Claude Managed Agents session can run with an effective workspace geo of `"us"` even though nobody selected it. Workspace geo is the control for where data sits at rest and where endpoint processing, such as code execution, takes place. The platform where Managed Agents sessions get this effective `"us"` value, and where the setting can't be configured, is Claude Platform on AWS.